**Trying out a scroll speed before saving it**

Claude Code lets you test wheel speeds by feel in fullscreen rendering (research preview) without guessing at a number. A dialog applies each adjustment immediately as you scroll: change the speed using `←` or `→`, go back to the auto-detected default by pressing `r`, and keep the result with `Enter`. Whole-number values reach 10, and where the terminal supports finer control, quarter steps go as low as 0.25. Outside the JetBrains IDE terminal, which doesn't offer it, you open this dialog with:

```text
/scroll-speed
```